An agent on Claude Platform on AWS that was built without an IAM role cannot be given one afterward. To run that work through a Managed Agents scheduled deployment (beta), create a new agent and include the role at that moment, somewhere other than the Claude Console, which has no way to assign it. The creation-time field involved is `execution_identity`.